Marcus administers Claude for an architecture studio on an Enterprise plan. He wants a feature available only to the design team, and his first instinct is to switch it on for the organization and narrow access afterward.

That order leaves a gap. If a feature is enabled at the organization level before members are moved to the Custom role and given appropriate custom roles, there is a brief window in which some members could use it through their previous role.

With role-based permissions, where custom roles assigned to groups decide what members can do, the switch comes last. Marcus first creates the custom roles in Organization settings > Roles, creates or syncs the groups, assigns roles to groups, adds members, and sets each member's organization role to Custom. Only when all five steps are done does he enable the feature for the organization.